# Explainer: the new turn versus the whole request in a Claude image chat

Developers building an image chat on the Claude API juggle two scopes. The *new turn* is the `user` message just written. The *request* is the entire history, which is resent on every call. Some rules concern one scope and some the other.

**What belongs in the new turn.** Only new images and the question. Suppose a comic-lettering tool on Claude Opus 5.6 opened with pages labeled `Image 1:` and `Image 2:`. The follow-up turn in Python looks like this, where the two data variables hold base64-encoded PNGs:

```python
new_turn = {
    "role": "user",
    "content": [
        {"type": "text", "text": "Image 3:"},
        {"type": "image", "source": {"type": "base64", "media_type": "image/png", "data": image3_data}},
        {"type": "text", "text": "Image 4:"},
        {"type": "image", "source": {"type": "base64", "media_type": "image/png", "data": image4_data}},
        {"type": "text", "text": "Does the lettering here match Image 1 and Image 2?"},
    ],
}
```

The layout repeats the first turn: label, image, label, image, question last. Claude Opus 5.6 examines the images in a request together, which suits page sequences and difference questions, and it can reach pictures from previous turns. The labels give both prompt and follow-ups a stable name for each page.

**What is measured across the request.** The count that triggers the stricter dimension limit. Above 20 images, a cap tighter than 8000x8000 px applies to each one, and the tally includes images resent from earlier turns and any nested in `tool_result` content, such as computer use screenshots. At two pages per turn, the eleventh turn carries 22 images.

Two habits avoid that failure on every platform: keep each image's width and height at 3,000 px or below, or hold the request to 20 image and document blocks.